Before a regional credit union lets an agent reconcile branch reports on its own servers, the release manager asks whether the ready-made program that picks up the agent's jobs is still pre-release. A colleague suggests that switching to a different Claude model might get them a finished version.

Switching models changes nothing here. In Claude Managed Agents, a self-hosted sandbox is served by a worker, a process on your infrastructure that claims sessions from a queue and runs their tool calls. The prebuilt self-hosted workers are in beta on every model. That holds for `claude-opus-5-6`, `claude-sonnet-5-6`, `claude-haiku-5-5` and each other supported model alike.

The release manager should record the worker as beta whether the team runs the `ant` CLI worker or an SDK worker in Python, TypeScript or Go, and then choose the model on other grounds. The feature requires the beta header `managed-agents-2026-04-01`.